**Q: My agent picks tools in ways I can't explain. Is there any way to see why Claude called a particular tool, or what it made of the result?**

Yes. Combine extended thinking with tool use. Extended thinking is the Claude feature that shows the model's step-by-step thinking before it gives a final answer. When a request also includes tools, that thinking gives you transparency into two things: how Claude decides which tools to use, and how it interprets the results those tools return.

On Claude Sonnet 5.5 (`claude-sonnet-5-5`), pass `thinking={"type": "adaptive", "display": "summarized"}` next to your `tools` list in the Messages API request. The `display` setting matters, because on this model it defaults to `"omitted"`, which returns thinking blocks with empty text.